**Choosing the claude.ai Project for a Claude Code session's usage reports**

On Enterprise plans, a Claude Code session's usage reports can be tied to a claude.ai Project, subject to the organization's data and compliance setup. The command that sets the Project is `/project`. It takes an `id`, an `address`, or `clear` as its argument, plus an optional `--save` flag. It works only with feature-flag fetching and with Claude Code v2.1.345 or newer.